**GitHub App installed, but Claude Tag still can't reach the repository**

An organization can have the github.com GitHub App installed and still see Claude Tag fail to find a repository in Slack, if that repository doesn't live on github.com. The install's coverage doesn't extend to repositories on GitHub Enterprise Server, abbreviated GHE. For those, the thing to verify in place of the app installation is the host registration: make sure the GHE host is registered.